# Code review: switching from Claude Opus 5 to Claude Opus 5.5

The pull request changes only the model name in this Python SDK call to the Claude Messages API, from `claude-opus-5` to `claude-opus-5-5`:

```python
response = client.messages.create(
    model="claude-opus-5-5",
    max_tokens=4096,
    thinking={"type": "disabled"},
    messages=[{"role": "user", "content": "Review this function for bugs"}],
)
```

**Blocking: the `thinking` argument.** Adaptive thinking is always on for Claude Opus 5.5, with no off setting. A disabled type returns a 400 error at any effort level, so remove this line. Effort, the `output_config.effort` value that governs token spending, is the primary control for reasoning and cost on this model.

**Silent behavior change: no effort is set.** Claude Opus 5 and earlier Opus models default to `high`, while Claude Opus 5.5 defaults to `medium`. The same request therefore runs one level lower after the swap. `medium` is the recommended start, and writing `output_config={"effort": "medium"}` makes the choice visible.

**Don't copy the old tuning.** For Claude Opus 5, the guidance was `high` first, `xhigh` for demanding coding and agentic work, `max` when a task justifies unconstrained spending, and liberal use of `low` and `medium` where evals hold. That model also called for a fresh effort sweep in place of inherited settings. Claude Opus 5.5 supports the same five levels, and several should be tested on our own tasks.

**If tests favor `xhigh` or `max`.** Set a large `max_tokens`, since it caps thinking plus response text.

**Optional.** Claude Opus 5.5 accepts a per-message `output_config`, which shifts effort mid-conversation and keeps the prompt cache intact.